A step taken for Amazon Bedrock can alter data retention outside AWS. When the admin accepts the terms for offering zero data retention (ZDR) to customers, workspaces on Claude Platform may switch to ZDR at the same time: all of them that lack 30-day retention. Split the eligible traffic from the rest in those workspaces first. This side effect needs two conditions, namely that the Anthropic organization chosen for the AWS link serves end customers on Claude Platform and that it has Legacy ZDR.